A self-hosted environment is where an organization can route Claude Code cloud sessions so that they run on its own compute instead of the default Anthropic-managed VMs. Sessions routed this way also read the managed settings file in the runner image, so an `availableModels` allowlist (the setting that restricts which models users can select) can be enforced from that image. The file does not apply unconditionally: Claude Code's rules for combining managed sources determine when it takes effect.